**Changing code across packages from a subdirectory session**

Suppose a type in a monorepo is imported by both the `api` package and the `web` package, and it needs to change. A developer who launched Claude Code inside `packages/api/` has given Claude read and write access to that folder's files, which doesn't cover the whole job. Because the edit spans packages, the sibling directory must be opened to Claude explicitly. In Claude Code, this is done by adding a directory, with the `--add-dir` flag or the `additionalDirectories` setting.